**The order of steps for a working file rewind**

A dependable rewind in the Claude Agent SDK follows a fixed sequence. The original session starts with file checkpointing on (`enableFileCheckpointing: true` in TypeScript, `enable_file_checkpointing=True` in Python). The code stores the UUID of the first user message and runs the session to its end. A resumed query with an empty prompt then calls `rewindFiles()` a single time. This pattern is the remedy for "No file checkpoint found for this message". In this TypeScript code, `opts` holds the original options:

```typescript
const rewindQuery = query({
  prompt: "",
  options: { ...opts, resume: sessionId }
});

for await (const msg of rewindQuery) {
  await rewindQuery.rewindFiles(checkpointId);
  break;
}
```